A member of an online token community keeps running into questions during the week. One day it is a governance proposal coming up for a vote, another day a token unlock, and later the fees that a certain protocol collects. He would like answers grounded in data.

The part of the Blockworks plugin for Claude that fits is crypto-research, a skill that answers crypto questions with Blockworks data. It is meant for use when a user asks about a crypto asset, a protocol, an exchange, a fund, a token unlock or a governance proposal. Market metrics are in scope too, such as price, TVL, fees or revenue. All three of his questions fall within that list, so with the plugin added he can put them to Claude as they come up.